To build a server for Zoom Realtime Media Streams (RTMS), a developer following the quickstart in the Zoom plugin for Claude picks between two routes. One installs an npm package, the `@zoom/rtms` SDK, alongside Express:

```bash
npm install @zoom/rtms express
```

The other starts from Zoom's official sample code: run `git clone https://github.com/zoom/rtms-samples.git`, then `cd rtms-samples/boilerplate/working_js`, then `npm install`. That route uses RTMSManager, and it is the one the quickstart recommends.